**`autoMemoryDirectory` in Claude Code**

`autoMemoryDirectory` in `settings.json` moves Claude Code's auto memory, the notes Claude writes for itself, to another location.

```json
{
  "autoMemoryDirectory": "~/my-custom-memory-dir"
}
```

The value must be an absolute path or begin with `~/`. Any settings scope can supply it: user, project, local, policy, or `--settings`. In a project's `.claude/settings.json` or `.claude/settings.local.json`, it falls under the same workspace trust rule as hooks in settings files. While `permissions.blockReadsOutsideWorkingDirectories` is on, Claude Code won't load auto memory from a directory picked by a repository-supplied settings file, wherever that directory sits.